Some agent jobs recur on a known rhythm: triaging every night, scanning for compliance once a week, checking a monitor every hour. On Claude Platform, the fit for these jobs is the Managed Agents scheduled deployment, available in beta. The developer supplies a cron schedule, and every firing produces a session on its own, without application code having to create that session at the right moment.